**`BetaAnalyticsSkillChatCoworkUnifiedMetrics`**

`BetaAnalyticsSkillChatCoworkUnifiedMetrics` is an object in the Claude API's beta Analytics API that records a skill's use in Chat and Cowork unified (Cowork's features inside claude.ai chat) on one day. Its `chat` part holds the skill's use in chat conversations, and its `sessions` part holds use in Cowork sessions. Two related objects cover use recorded while members had Chat and Cowork unified turned on: `BetaAnalyticsSkillChatCoworkUnifiedChatMetrics` for chat conversations and `BetaAnalyticsSkillChatCoworkUnifiedSessionsMetrics` for Cowork sessions.